**Which IDs go in the URL when updating a service account's workspace role on the Claude API?**

Two, and both are strings. The Update Service Account Workspace Member endpoint has this path:

```
POST /v1/organizations/workspaces/{workspace_id}/service_accounts/{service_account_id}
```

`workspace_id` comes first and is the ID of the workspace in which the role should change. `service_account_id` comes last and is the ID of the service account being updated. The role itself is not part of the path; it travels in the JSON body as `workspace_role`. The request must be authenticated with an `org:admin` OAuth access token, since Admin API keys are refused here.